**Claude Console account and immediate API access**

A Claude Console account gives immediate access to the Claude model family via API. Creating the account is the only step, and there is no need to contact Anthropic beforehand. This holds independently of Anthropic's External Researcher Access Program, which provides free API credits for high-priority AI safety and alignment research and requires an application. That application concerns the free credits, not the ability to reach Claude models over the API.